**When every Claude for Government Compliance API call returns 400**

A collector whose previously valid key starts getting a 400 error on each request to `/gateway-api/v1/compliance/activities` may be facing a tenant-wide switch. Another sign is that no one can create a new key for this API in either admin portal, organization or tenant. Listing keys and revoking them keeps working in both portals, which matters if a key has leaked. This combination results when a tenant administrator of Claude for Government turns off the **Compliance API** setting on the tenant Config page.